Devon is a junior engineer at a sales-training company. His lead asked for one route that can answer Zoom's setup check and also accept ordinary notifications afterward, and he wants a working pattern to start from.

The Zoom plugin in the anthropics/knowledge-work-plugins repository gives a Node.js example for webhook URL validation that does both:

```javascript
const crypto = require('crypto');

app.post('/webhook', (req, res) => {
  const { event, payload } = req.body;

  if (event === 'endpoint.url_validation') {
    const hashForValidation = crypto
      .createHmac('sha256', WEBHOOK_SECRET_TOKEN)
      .update(payload.plainToken)
      .digest('hex');

    return res.json({
      plainToken: payload.plainToken,
      encryptedToken: hashForValidation
    });
  }

  // Handle other events...
  res.status(200).send();
});
```

The handler branches on `event`. For `endpoint.url_validation` it hashes `plainToken` with the webhook secret token and returns both values as JSON. Any other event reaches the final line, `res.status(200).send()`. Devon adds his own event handling where the comment sits.